To make the Anthropic Python SDK obtain its JWT-SVID (identity token) from a function that queries the Idira Secure Workload Access (SWA) Agent, the client needs that function plus the IDs of the federation rule, organization, service account, and workspace. The code reads those IDs from the environment variables shown below. One object bundles all five values for Workload Identity Federation with the Claude API: `WorkloadIdentityCredentials`.

```python
import os
import anthropic
from anthropic import WorkloadIdentityCredentials
from spiffe import JwtSource  # pip install spiffe

jwt_source = JwtSource()

def fetch_jwt_svid() -> str:
    svid = jwt_source.fetch_svid(audience={"https://api.anthropic.com"})
    return svid.token

credentials = WorkloadIdentityCredentials(
    identity_token_provider=fetch_jwt_svid,
    federation_rule_id=os.environ["ANTHROPIC_FEDERATION_RULE_ID"],
    organization_id=os.environ["ANTHROPIC_ORGANIZATION_ID"],
    service_account_id=os.environ["ANTHROPIC_SERVICE_ACCOUNT_ID"],
    workspace_id=os.environ.get("ANTHROPIC_WORKSPACE_ID"),
)
client = anthropic.Anthropic(credentials=credentials)
```